**Letting Claude Tag reach a host that needs no credential**

When Claude, working in Slack through Claude Tag, should be able to reach a host and no credential is involved, an admin adds that host in the place where it's needed. First decide the place: all of Slack, one workspace, or one channel. Open its page (the **Slack** page, or the workspace's or channel's page) from the **Channels** tab in the Claude Tag admin settings. Then select **Add** under **Claude's access**, and the choice to make in that menu is **Domain**.